Amara designs the interface of a desktop assistant that connects to several Model Context Protocol (MCP) servers. When a server has a question for the user, she would like to show it in a side panel, and she asks whether a particular dialog style is required.

MCP calls these server questions elicitation, and the protocol mandates no specific user interaction model for it, so the side panel is allowed. Certain obligations hold whatever the layout. An MCP client MUST make clear which server is requesting information, respect user privacy, and provide clear decline and cancel options.

Each mode adds a rule. In form mode, which collects structured data through the client, users must be able to review and modify their responses before sending. In URL mode, which leads to an external page, the client must clearly display the target domain or host and gather consent before navigating there.